Running the worker for a self-hosted Managed Agents (beta) environment calls for one class, found in a separate module in each SDK. In Go, look in `anthropic-sdk-go/v2/lib/environments`. For TypeScript the path is `@anthropic-ai/sdk/helpers/beta/environments`, and Python keeps it in `anthropic.lib.environments`. All three locations provide the class under the name `EnvironmentWorker`.